A DevOps apprentice at a freight broker is filling in a lookup table that maps each failure of the team's key-removal script to an alert. Her table has a row for status 400 and nothing for 403.

The script calls the Claude API's Delete External Key endpoint, `DELETE /v1/organizations/external_keys/{external_key_id}`, which can return the error code `sandbox_egress_restricted` with HTTP status 403. The code is found at `error.details.error_code` in the response body, so her new row should match on that field and that exact string.

The row sits next to the endpoint's other specific code, `external_key_in_workspace_policy`, which uses HTTP status 400. Her table should also keep a default entry, because the endpoint can return the general HTTP errors of the Claude API too.